`semrush-keyword-research` is among the skills that the Claude marketplace lists for the Semrush Skills - Automations.app plugin. The listing describes three steps for it. It plans research in the Semrush Keyword Magic Tool, it filters keywords by intent and relevance, and it turns seed topics into prioritized page opportunities.